"The old sessions are long finished, so their files are safe somewhere, right?" A product manager at a patent-search startup asks this before the team removes its agent from Kubernetes.

They aren't. Uninstalling self-hosted Claude Managed Agents deletes the `cma` and `cma-server` namespaces and everything in them. That includes Secrets, any database running there, and the sessions' `/workspace` volumes. Every session loses its files however old it is, so the search reports worth keeping must be copied out before the first uninstall step.

Two things outlast the removal. A database outside those namespaces isn't touched. And if the storage class's reclaim policy is `Retain`, the disks behind the deleted volumes stay until someone deletes them, which gives the team one more item to clear afterward.